**Decision guide: ranked search or Checkatrade Express?**

The Checkatrade plugin for Claude, which covers tradespeople in the UK, offers two routes to getting work done. It exposes two tools, `bookExpressJobV1` and `findTradespeopleV1`. The kind of job determines which routes are open.

**Use the ranked search for household problems and projects of any of these kinds.** The plugin's listing gives as examples:

- Water and drainage: a leaking or dripping tap, a blocked drain or toilet, a burst pipe.
- Heating: a broken boiler, no hot water.
- Electrics: faulty wiring, a tripping fuse box.
- Roof and fabric: a roof leak or missing tiles, damp.
- General work: an odd job for a handyman, a repair, an emergency callout.
- Bigger projects: a renovation, loft conversion or extension.

For such requests Claude produces a ranked list of local tradespeople. It shows star ratings and review counts, Checkatrade badges, contact numbers and direct profile links, which lets the user compare candidates and contact them.

**Look for Checkatrade Express when the job is common and straightforward.** Express options have a fixed price, and Claude can surface them in addition to the ranked results. The listing names these jobs:

- boiler servicing and repair
- gas safety certificates (CP12)
- central heating maintenance
- basic plumbing or electrical work

A loft conversion appears only among the search examples, so the ranked results are the described route for it. A boiler fault appears on both lists, as a broken boiler and as boiler repair, so either route may apply.